A user who types "search for the migration" might mean any of several projects. A sample answer to that request opens with "I found references to a few migrations. Are you looking for:" and then numbers three invented candidates: the database migration (Project Phoenix), the cloud migration (AWS → GCP) and the email migration (Exchange → O365). The user chooses among them. This illustration of a focused clarifying question appears in `search-strategy`, a skill within the enterprise-search plugin of the anthropics/knowledge-work-plugins repository on GitHub.